A skeptical general counsel, Beatriz, has agreed to try Claude once. Her playbook is loaded in a Claude project, which supplies its files and instructions to every chat started there, and her tools are connected. She's tempted to hand over the live negotiation on her desk, but she'd have nothing to measure the output against.

A better first task is one she can check easily. She picks an NDA that she negotiated recently, because her own redline from that deal already exists. In the NDA playbook project, she starts a chat, attaches the counterparty's draft, and asks Claude to review it against the playbook.

She can request a review doc with a recommendation, then a redline in Word once she agrees with the findings. Comparing Claude's results with her own redline shows where they match and where they differ.